Claims adjusters chat with an insurance damage-estimate tool built on the Amazon Bedrock InvokeModel API. Today the code edits the request's top-level effort whenever a question looks easy, which can invalidate all or part of the prompt cache.

Per-message effort avoids that: a `system` message with empty `content` sets `output_config.effort` for later turns, and the top-level value stays put. On Amazon Bedrock (`bedrock-runtime`) it is in beta for six models: Claude Fable 5.2, Claude Mythos 5.2, Claude Fable 5.1, Claude Opus 5.6, Claude Opus 5.5 and Claude Sonnet 5.6. Claude Mythos 5.1 is absent from that list, though the separate Amazon Bedrock listing includes it.

The beta value goes into the request body, in the `anthropic_beta` array, instead of a header:

```json
"anthropic_beta": ["mid-conversation-output-config-2026-07-01"]
```